A developer building a market-research assistant has one session in which several subagents work on different companies. The dashboard should show one row per subagent, but the developer has been guessing who is who by tagging log lines by hand.

Claude Managed Agents (beta) has session threads for this. A session thread is the event stream of a single subagent inside a multiagent session. All thread endpoints sit under `/v1/sessions/{session_id}/threads`. To enumerate them, call the ListThreads operation:

```
GET /v1/sessions/{session_id}/threads
anthropic-beta: managed-agents-2026-04-01
```

The result is paginated, so the dashboard should expect the list in pages. The Python and TypeScript SDKs expose it as `client.beta.sessions.threads.list`, and Go as `client.Beta.Sessions.Threads.List`. The SDKs set the beta header automatically on session calls. Raw HTTP requests also need an `anthropic-version` header and an API key.